**Q: Our platform team has given me all the Kubernetes details for Binder Gauntlet. Where do I put them so that Claude Code uses them?**

They go in `TOOLS.md`, the file in which you tell Claude how to call each design tool, under the heading "Where the GPU work runs". For Route B of Anthropic's Binder Gauntlet plugin, which runs GPU steps as cluster batch jobs, write down these Kubernetes values:

- the context
- the namespace
- the image
- the GPU resource name
- the node selector and tolerations
- the storage class
- a short run id

The guide's `TOOLS.md.example` already has the lines for them.